**Letting Claude deliberate before it queries an inventory tool**

Imagine a warehouse assistant on the Claude API that should reason about a question and only then check stock. The developer writes the condition into the prompt, such as "call the stock tool whenever a product is named," and sets `tool_choice` to `auto`. That value is accepted under adaptive thinking and under deprecated extended thinking, as is `none`. If the developer also needs certainty about how the tool input or final answer is shaped, the features to add are strict tool use or structured outputs.